After running a structured outputs request from the shell, with either cURL or `ant messages create`, where is the extracted data? Say `claude-opus-5-6` was given an email and a JSON schema in `output_config.format` with three string fields and one boolean. The result resembles `{"name": "John Smith", "email": "john@example.com", "plan_interest": "Enterprise", "demo_requested": true}`. To find it, look inside the response's text content block.